The Claude 3 Model Card provides detailed documentation of the Claude 3 models, and the latest 3.5 addendum is included in it. Anthropic hosts the document at https://www.anthropic.com/claude-3-model-card. It is also linked from "Model cards", the Claude Platform docs page that lists the system cards and model cards for Claude models.